**Customer raised our cap ten seconds ago. Still refused. Broken?**

Probably not. A change to a Linked billing spend cap (the monthly amount that your app can bill a customer, in beta on Claude Platform) needs about a minute to apply, so retry after that.

Once a cap is reached, refusals end in one of two ways. The customer raises or removes the cap, or the clock reaches 00:00 UTC on the first day of the next month. The reset follows UTC, not the customer's local midnight. If `linked_organization_spend_limit_reached` continues well past a minute, the cause may be the organization's **Monthly spend limit** or a lack of credit that can pay, since both produce the same error.